A developer who wants to try a Claude API capability before it reaches general release is looking for a beta feature. Anthropic makes these available early to collect feedback and test what is new. In TypeScript or JavaScript code that uses `@anthropic-ai/sdk`, the Anthropic TypeScript SDK, turning one on means finding the beta header value for that particular feature and listing it when the message is created. The request field that holds these values is `betas`, and most beta features are reached under the client's `beta` property, for example through `client.beta.messages.create()`.